**Q: Code Mode in Claude Code 2.1.339: what's new, and can I resume one of those sessions somewhere that has the mode switched off?**

Three features were added to Code Mode in Claude Code 2.1.339: Remote Control, the `/background` command and the `/fork` command.

Resuming changed in the same version. When you resume a Code Mode session in a place where Code Mode is off, the session usually moves to the ordinary tools instead of being refused. That move is for good, so the session stays on the ordinary tools afterward. The changelog says "usually", which means the switch is the common outcome and not a guaranteed one.